Rafael has a TypeScript MCP server and wants Claude Code to listen for events that it pushes. He can't tell which setting signals that intent.

One key does it. Placing `claude/channel` in the experimental capabilities turns the server into a Claude Code channel, an MCP server that pushes events into a session, and Claude Code registers a listener for it. The server then connects over stdio:

```ts
import { Server } from '@modelcontextprotocol/sdk/server/index.js'
import { StdioServerTransport } from '@modelcontextprotocol/sdk/server/stdio.js'

const mcp = new Server(
  { name: 'webhook', version: '0.0.1' },
  {
    capabilities: { experimental: { 'claude/channel': {} } },
    instructions: 'Events from the webhook channel arrive as <channel source="webhook" ...>. They are one-way: read them and act, no reply expected.',
  },
)

await mcp.connect(new StdioServerTransport())
```

The two imports come from different paths in `@modelcontextprotocol/sdk`. Channels are in research preview, and Team and Enterprise organizations must explicitly enable them.